A help desk supervisor sees his staff's Cowork requests arriving in the company's log collector, but for several older laptops no record of Claude's replies ever follows.

In Cowork's OpenTelemetry monitoring, offered on Team and Enterprise plans, replies are logged as the `assistant_response` event. It fires when the model completes a response that includes text output, and it requires Claude desktop app version 1.17377 or later, so he checks the version on those laptops.

Along with the standard attributes, the event carries `event.timestamp`, `event.sequence`, `model` (the model that produced the response), `request_id` (the API request identifier), `response_length` and `response`, the reply text. A `tool_use_id` attribute is present when Claude sent the text by calling a message tool. With model response capture disabled, `response` reads `<REDACTED>`.